A graduate student has finished a literature summary in Claude Docs. His supervisor wants a Word file, the lab wiki takes Markdown, and Friday's meeting calls for slides. He has started copying paragraphs out by hand.

Claude Docs exports directly. He clicks "Export" and chooses a format:

- Word (.docx)
- PDF (.pdf)
- Markdown (.md)
- Google Docs
- HTML, under "More formats"
- Plain text, under "More formats"

Word serves the supervisor and Markdown serves the wiki. If he looks for HTML or plain text, he has to open "More formats" to find them.

The meeting deck takes a different route. He asks Claude to turn the doc into a presentation with Claude Slides.